Suppose a Claude Tag thread about a subscription was already under way when an admin connected Stripe. To use the connection there, a member asks Claude to use Stripe, naming the service in the message. That request is unnecessary in threads started afterward in a channel with the connector on, because they pick up the Stripe connector automatically.